A question to Claude about video playback, encoding, transcoding, streaming, player integration or video analytics, or simply a mention of Bitmovin, is the kind of request that one skill in the Bitmovin plugin for Claude is meant to handle. That skill serves as the hub for Bitmovin video infrastructure and shares the plugin's name: `bitmovin`.